# How to collect the results of a Claude Managed Agents run

Claude Managed Agents (CMA) runs an agent in a session, which is one run in a provisioned sandbox. The steps below follow the CMA API reference in Anthropic's launch-your-agent skill for Claude Code.

**Step 1: wait for `idle`.** The agent saves what it produces in `/mnt/session/outputs/`. Do not list those files until the session's `status` is `idle`. When the run settles, each output file is re-finalized and given a new `file_id`, so an ID noted during the run can return 404 on `/content`.

**Step 2: list and download.** Listing is scoped to the session through `scope_id`.

```bash
BASE=https://api.anthropic.com/v1
H=(-H "x-api-key: $ANTHROPIC_API_KEY" -H "anthropic-version: 2023-06-01" \
   -H "anthropic-beta: managed-agents-2026-04-01" -H "content-type: application/json")
curl -sS "$BASE/files?scope_id=$SESSION_ID" "${H[@]}" | jq -r '.data[] | "\(.id) \(.filename)"'
curl -sS "$BASE/files/$FILE_ID/content" "${H[@]}" -o output.md
```

With the `ant` CLI the same two actions are:

```bash
ant beta:files list --scope-id "$SESSION_ID" --beta managed-agents-2026-04-01
ant files download --file-id "$FILE_ID" --output output.md
```

If a download does return 404, list again. The file still exists under its fresh ID.

**Step 3: read the usage.** `GET /v1/sessions/:id` returns a `usage` object with input, output and cache tokens, `list_cost` in whole cents, and `active_seconds`. The reference recommends reading it after each run. Scripts that poll should allow for the organization-wide rate limits of 1,200 reads per minute and 300 creates per minute.

**Step 4: clean up.** Archive a session once you are done with it, and never leave one in the `running` state.